**A cache read on the Claude API costs the same fraction for every model, doesn't it?**

*My spreadsheet applies one prompt caching multiplier across the board, and I'm about to add batch jobs too.*

That assumption will skew your numbers, because the price of a cache read differs by model. Claude Opus 5 charges $0.50 per million tokens for cache reads, which is 10% of its $5 base input price, while Claude Opus 5.6 charges 5% of its base input price and Claude Fable 5.2 charges 2.5%. Batch API requests are 50% off. Take your figures from the Pricing page at https://platform.claude.com/docs/en/about-claude/pricing, which holds Claude's full price list, including batch discounts and prompt caching rates.